**`disallowed_tools` in the Claude Agent SDK for Python**

`disallowed_tools` is the setting that blocks specific tools in the Claude Agent SDK for Python. It matters because Claude starts with the full Claude Code toolset by default, which includes Read, Write, Edit, Bash and others. The similarly named `allowed_tools` does a different job: it auto-approves the tools it lists, and leaving a tool off that list does not remove it from Claude's toolset.